**My coworker's Claude Code status line shows rate limit usage. I copied her script and get nothing. I assumed everyone gets that data, so what's broken?**

Possibly nothing, because `rate_limits` isn't sent to everyone. Claude Code includes that object in the status line JSON in two cases only: you subscribe to claude.ai Pro, Max or Ultra, or you work behind a Claude apps gateway that sets a spend limit for you. If neither describes your setup, the key isn't in the JSON your script receives on stdin.

Timing matters as well. For users who do qualify, `rate_limits` shows up only after the session's first API response, so a just-launched session lacks it. Check again once Claude has replied, and write the script so it tolerates the missing key.